**Could someone walk me through what the MCP Inspector actually sends when I run a tool as a task against a pre-2026-07-28 server?**

On a legacy-era connection, the **Tasks** tab appears once the server advertises `capabilities.tasks`. Enable **Run as task** and run the tool, and the task is listed in that tab. Four methods do the work:

- `tasks/list` populates the tab.
- `tasks/get` polls the task.
- `tasks/result` fetches the completed payload, and this call is blocking.
- `tasks/cancel` is sent when you click **Cancel**.

This flow is specific to the legacy era. On a modern connection (revision 2026-07-28) the Inspector has no **Run as task** control, no `tasks/list`, and no blocking `tasks/result` call.